Leaving a Claude Team or Enterprise organization can cut off access to the artifact links that a member downloaded earlier, because those links may no longer open for them. The download holds the member's own chats plus links to artifacts the member owns, and it omits the contents of uploaded files. This is the member's personal Claude data export, which an owner has to allow for the organization first.